Handing an AI agent only the tools that are relevant to its task is possible when the agent works with CloudBees Unify, a DevSecOps platform. The scope of tool access can be set for each request, so it follows what the agent is doing at the time. Per-request scoping is a capability stated in the Claude marketplace listing for the CloudBees Unify MCP Server.